**Two risks of deleting `permission_policy` from an `ant apply` file**

`permission_policy`, a key nested in a toolset's `default_config`, should not simply be deleted from a Claude Managed Agents file synced by the Anthropic CLI's `ant apply` (2.18.0 or later). First, the command can report no change while the old value stays in place. Second, any other update to that resource can reset the key to its default, and the plan shows nothing about it. Other nested keys carry the same risks, apart from `metadata` keys. Writing out the full value avoids both.